**Q: Apart from seating, bulk and clone tools, what else turns up in the RSVPify connector's tool list for Claude?**

RSVPify's Claude marketplace listing names further tools, the actions Claude can call in the RSVPify event operations platform. These also include:

- `build_agent`
- `complete_import`
- `counts_by`
- `create_agenda_item`
- `create_block`
- `create_campaign`
- `create_contact`

Four of the seven start with `create_` and are named for an agenda item, a block, a campaign and a contact. The remaining three are `build_agent`, `complete_import` and `counts_by`. They appear on the same list as guest tools such as `check_in_guest`, bulk tools such as `bulk_tag_guests` and cloning tools such as `clone_event`.